**Output rules in the LlamaIndex ReAct system prompt**

The LlamaIndex ReAct agent system prompt, as printed in the Claude Cookbook's Python tutorial (March 2024), sets format rules for the model. It must always start with a Thought, its line of reasoning. The Action Input, which carries a tool's keyword arguments, must be valid JSON with double quotes and not single quotes. When tool use is over, the model must reply in one of two formats:

```
Thought: I can answer without using any more tools.
Answer: [your answer here]
```

```
Thought: I cannot answer the question with the provided tools.
Answer: Sorry, I cannot answer your query.
```